**My handler for failed deployment runs switches on `environment_archived` and `rate_limited` and never matches. What are the real strings?**

The `error.type` values carry an `_error` suffix. On a failed run of a Claude Managed Agents scheduled deployment (beta), they include:

- `session_rate_limited_error` for a rate-limited trigger
- `environment_archived_error`, `agent_archived_error` and `vault_archived_error` for archived resources
- `vault_not_found_error` for a missing vault
- `unknown_error`

The list isn't exhaustive, since a run that can't have async tools fails with `session_creation_rejected_error`, so keep a default branch. To see what your own deployment has produced, list its failures with the TypeScript SDK:

```typescript
for await (const run of client.beta.deploymentRuns.list({
  deployment_id: deployment.id,
  has_error: true,
})) {
  console.log(run.created_at, run.error?.type, run.error?.message);
}
```